**Q: I assumed that two Claude Code sessions opened in the same project folder would coordinate with each other. Is it safe to run them that way?**

That assumption is mistaken. Parallel instances of Claude Code aren't aware of what the other instances are doing. When they share one project folder, two of them might modify the same file at the same time, and the outcome can be conflicting or invalid code. File conflicts of this kind are the main problem with running instances in parallel.

The fix is separation. Give each Claude Code instance its own copy of the project, let it make its changes there, and merge those changes into the main project afterward.